**Q: What does the finished memo from a claude-for-legal SaaS review contain?**

The saas-msa-review skill uses the vendor-agreement-review memo structure, which already carries the privilege header, and adds a SaaS section after the standard playbook checks. Its template opens with a Bottom line (can sign, fight for X first, or walk) and AI and machine learning rights. Findings follow on auto-renewal (renewal date, cancel-by date, renewal price mechanism, playbook fit and a flag for the renewal-tracker skill), price escalation, data exit, SLA, subprocessors and service changes. Data exit is marked as the one the business owner should read, and the SLA part is skipped if the service is not business-critical.